Pulling usage charges or operation logs from Zoom Phone involves a different OAuth read scope per report. Three reports cover charges (SMS/MMS, fax and calls) and one covers operation logs. None has an unsuffixed scope. The Reports table in the granular scopes reference of the Zoom plugin for Claude lists the following `:admin` forms, in that order here, and a matching `:master` form for each:

```
phone:read:sms_charges:admin
phone:read:fax_charges:admin
phone:read:call_charges:admin
phone:read:operation_logs:admin
```